The Kowalah plugin in the Claude marketplace bundles one connector and several skills. The connector, also named Kowalah, connects to `mcp.kowalah.com`. The skills include `buyer-enablement-tools`, `campaign-planning`, `churn-reduction`, `content-production`, `customer-advocacy` and `customer-interviews`. Each skill's description on the listing opens with a question or problem a marketing team might raise about its work.